# Worked example: testing a new Claude Code marketplace from a local checkout

Priya maintains a marketplace, a plugin catalog for Claude Code, in `~/work/tools`. She runs Claude Code v2.1.295 and tests the add from her shell.

**First attempt.** From her home directory she runs:

```shell
claude plugin marketplace add ./tools
```

Claude Code answers `Path does not exist: <path>`, with the resolved path filled in. Relative paths resolve against the current directory, and her home directory has no `tools` folder. She can run the command from `~/work` or give the absolute path of the marketplace directory.

**Second attempt.** From `~/work`, she names the wrong file:

```shell
claude plugin marketplace add ./tools/README.md
```

The reply is `File path must point to a .json file (marketplace.json)`. Two local targets qualify: a `.json` file, or a directory that holds `.claude-plugin/marketplace.json`.

**Third attempt.** She passes `./tools` from `~/work`. The add is refused and nothing is registered:

```text
Cannot add marketplace "_internal": Claude Code cannot install plugins from a marketplace with this name.
```

The `name` in her `marketplace.json` supplies the part after `@` in plugin ids like `my-plugin@my-marketplace`. Each part must start with a letter or digit and may contain only a-z, A-Z, digits, `.`, `_` and `-`. An underscore is allowed inside a name, but `_internal` starts with one. A Claude Code version earlier than v2.1.295 reported this same add as successful.

**Fix.** As the owner, Priya changes `name` to `internal-tools` and adds the marketplace again, then checks for it with `/plugin marketplace list` in a session. Someone adding a marketplace they don't own would need to ask the owner to rename it.